The CI/CD play in Anthropic's AI-native SDLC playbook rests on one governing principle: the agent may act up to the production gate and cannot pass it. Three controls enforce it. Branch protection turns anything the agent writes into a PR with no direct path to main. The production deploy hook blocks the release until a named release manager authorizes it. Per-environment permission tiers set how much the agent may do on the way to the gate. Each non-interactive run also acts under the agent's own identity, so the pipeline log separates the agent's actions from those of the engineer who triggered it.